**Q: This is driving me a little crazy. I upgraded the Anthropic Python SDK to the latest version, the install finished fine, and the new features I wanted still aren't there. What am I missing?**

Most likely your Python environment is still using an older version of the `anthropic` package. When you've upgraded to the latest release and expected features don't show up, that mismatch is the likely cause. Check what your program really loads by adding this to the code that lacks the features:

```python
import anthropic

print(anthropic.__version__)
```

The printed value is the SDK version in use at runtime. If it's older than the release you installed, the upgrade hasn't reached the environment that runs your application.